**Q: What exactly is the "Small Business" plugin in the Claude marketplace?**

Small Business, also called Claude for Small Business, is a plugin listed in the Claude marketplace. It gives small business owners 43 pre-built workflows that are ready to run, covering both the running of the business and its growth. The workflows operate inside the tools the owner already uses, and the listing says the plugin supports a majority of those tools. To start one, the owner either describes the job in plain English or runs a command such as `/monday-brief`, and Claude does the work.